**Code that strips introductions from Claude's answers**

An application that must cut an introductory sentence from each Claude API response, or pick values out of prose, is waiting for tokens it discards and doing parsing work afterward. Both symptoms indicate that the shape of the answer should be enforced by a schema. The feature for this is structured outputs. Adopting it brings one delay to expect: whenever a schema is new or has been edited, there is a one-time wait for compilation.